An admin who has a person's email address and wants to find the matching member of a Claude Enterprise organization can run that lookup by API. The same admin can also pull the list of members, change someone's role, or take a person out of the organization. Anthropic made these member operations available in the Admin API, in beta as of July 14, 2026.